Just 3% of respondents had no plan to build or implement AI agents over the next year. Of the total, 13% planned autonomous agents for strategic initiatives requiring minimal human oversight, 16% planned agents for repetitive single-step tasks like data entry or basic customer queries, and 29% planned agents for cross-functional projects, a share that reached 38% among enterprises. The most common plan, at 39%, was agents for multi-step processes within single departments. This breakdown appears in the 2026 State of AI Agents Report, a claude.com guide.